**How do I tell Claude "that didn't work" after running a tool it asked for?**

Set `is_error: true` on the `tool_result` block, the block that carries a tool's outcome back to the Claude API. The flag marks the call as failed, and the block's `content` holds the error message.

Tools do fail in practice: a date arrives malformed, or a calendar API turns down an event with too many attendees. In a hand-written agent loop, catch the error and send it back this way instead of letting the program crash. In Python, where `block` is the `tool_use` block and `exc` is the caught exception:

```python
{
    "type": "tool_result",
    "tool_use_id": block.id,
    "content": str(exc),
    "is_error": True,
}
```